Curative, the employer health insurer that built the provider-contracting agent Gwen on Claude, planned to bring agents to care navigation as its next step. That plan was reported in the November 10, 2026 claude.com article on the company, part of the "How startups build with Claude" series. The stated aim was to extend the reach of the 130 people at Curative who guide and coach its members.